**Q: Quick way to tell whether the claude-cookbooks research agent server is up locally? Which port?**

Port 8000. When the Claude Agent SDK research agent runs in hybrid mode, the local Docker path started with `docker compose up --build`, its server listens there, and you can check it from another shell:

```bash
curl http://localhost:8000/health
```

According to the hosting directory's interface contract, `GET /health` returns status 200 with `{"status": "ok"}` and serves as a liveness check for orchestration. The check applies to hybrid mode only, because the other local path, ephemeral mode, runs a single prompt without starting a server.